**Sizing a `doc-mock` in html-plan**

`doc-mock`, the html-plan element that renders an HTML mockup, comes with a sizing rule in the plugin's blocks reference: "Draw the smallest region that makes the point". That means one card, one menu or one row, at a design width `w` ≤ 480 with `frame="none"`, so the mockup stays readable on a phone. A full window is an overview only, and the author adds `thumbnail` to say that it is intended.

```html
<doc-mock frame="none" w="440"><template>…</template></doc-mock>
```